**Partial batches when polling MCP events**

A poll result with `hasMore: true` and an intermediate cursor means the server had more events than fit in a single batch and returned only part of them. With 120 events waiting and a cap of 50, for instance, the reply is partial. The client chooses that cap through the optional `maxEvents` parameter of `events/poll`, for example `"maxEvents": 50`, and a server default applies when the parameter is left out. This behavior comes from SEP-3415, the MCP Events extension (Final, created 2026-10-05).